If MCP Inspector v2 will neither load nor save secrets in `secrets.json`, look at how the encryption key is supplied. Setting `MCP_INSPECTOR_SECRET_KEY` together with `MCP_INSPECTOR_SECRET_KEY_FILE` causes the refusal, and so does giving `MCP_INSPECTOR_SECRET_KEY_FILE` an empty value. A key file that does not exist, cannot be read or has no content has the same effect. The behavior is deliberate: in these situations the Inspector's file store stops rather than silently dropping to plaintext.